When an `agent.tool_use`, `agent.mcp_tool_use` or `agent.custom_tool_use` event in a Claude Managed Agents session (beta, Claude API) has `evaluated_permission` set to `ask`, the tool call is pending a decision. The client copies that event's id into `tool_use_id` (1 to 128 characters) and picks `"allow"` or `"deny"` for `result`. These fields form a `user.tool_confirmation` event, which goes in the `events` array of `POST /v1/sessions/{session_id}/events`.

```json
{
  "events": [
    {
      "type": "user.tool_confirmation",
      "tool_use_id": "<id of the agent.mcp_tool_use event>",
      "result": "deny"
    }
  ]
}
```